# Worked Example: Computing a Confidence Band

The cash-flow-snapshot skill in Anthropic's Small Business plugin forecasts three windows, covering days 0–30, 31–60 and 61–90. This example works through one window using made-up figures.

**Net cash position.** Expected inflows are receivables due in the window, adjusted for mean payment lag (the average days from invoice or transaction date to receipt). Suppose they total USD 40,000. Expected outflows are payables due plus fixed costs falling in the window; suppose USD 12,000 and USD 18,000, for USD 30,000 in all. Inflows minus outflows gives a net cash position of USD 10,000.

**Where payment delays come from.** For PayPal, Stripe and Square, the skill pulls settlement history, meaning transaction date, amount and settlement date. The settlement lag, measured from transaction date to payout date, yields each processor's average payment delay and its variance.

**The band.** The skill's formula is:

```
band_pct = weighted_avg_stddev_days / avg_payment_lag_days
low  = net_cash × (1 − band_pct)
high = net_cash × (1 + band_pct)
```

With a weighted average standard deviation of 4 days and an average payment lag of 20 days, band_pct is 4 / 20, or 20%. The low estimate is 10,000 × 0.8, which is USD 8,000, and the high estimate is 10,000 × 1.2, which is USD 12,000. The skill rounds band_pct to one decimal place.

**The cap.** Had the standard deviation been 15 days against the same 20-day lag, the ratio would be 75%. The skill caps the band at ±50%, on the reasoning that higher variance means the data is too thin to model. It tells Claude to flag such a case instead.